`claudeAiImport.automatic3pImport` (boolean) makes Claude Desktop on 3P (third-party deployments) copy the computer's earlier third-party sessions once, in the background, independent of `enabled`. Unset is off except in Admin Console organizations. Without the Admin Console, `deploymentOrganizationUuid` must also be set, and only sessions stored before then are copied. Most copied chats and tasks continue without confirmation. Unasked, it also copies memory, global and project instructions, Instructions for Claude and project descriptions (used at once, unreviewed), project and task folders Claude can read and change, artifacts, scheduled tasks (which run if they were on), uploaded plugins that can run programs (unless `userPluginUploadsEnabled` is off), and saved skills (unless `skillCreationEnabled` is off).